**Q: I want my agent to keep its shell but never run `rm`, even in `bypassPermissions` mode. How do I do that in the TypeScript Agent SDK?**

Add a scoped rule to `disallowedTools`, a `string[]` option for `query()` that defaults to `[]`:

```typescript
import { query } from "@anthropic-ai/claude-agent-sdk";

for await (const message of query({
  prompt: "Run the tests",
  options: { disallowedTools: ["Bash(rm *)"] },
})) {
  console.log(message);
}
```

A scoped rule such as `"Bash(rm *)"` leaves the Bash tool available and denies matching calls in every permission mode, including `bypassPermissions`. The denial applies to the command as written, so keep that limit in mind when you rely on the pattern.

A bare name behaves differently. Writing `"Bash"` alone removes the tool from Claude's context entirely, which suits an agent that should have no Bash tool at all but isn't what you want here.